Finding measurable opportunities in an Amazon Ads account can start from an export of that account. A review of the exported data that spans campaign types, budgets, targeting and retail readiness is the job assigned to one skill in the Claude marketplace plugin Amazon Ads Optimizer – Automations.app. The plugin's listing names that skill `amazon-ads-account-audit`.